**Finish setup** is the Claude Console button that leads to the Terraform file for a Google Cloud bucket registered through the Admin API for Enterprise Frontier Safeguards (beta) customer-owned storage. To use it:

1. Open the Data retention page in the Anthropic organization that registered the bucket, and select **Organization** at the top.
2. Click **Finish setup** beside the bucket.
3. Select **Terraform** and enter your Google Cloud project's ID.
4. Download `customer-bucket-setup-gcs.tf` to an empty folder.